**`BetaContextManagementConfig` (Anthropic C# SDK, beta)**

`BetaContextManagementConfig` is the object that configures context editing and compaction for a Claude API request. It is assigned to the `ContextManagement` property of the beta `MessageCreateParams`, the class found in `Anthropic.Models.Beta.Messages`. Its `Edits` property is a list of the edits that the request asks for. Compaction is one such edit, written `new BetaCompact20260112Edit()`, and it is accompanied by the beta flag `compact-2026-01-12`.

```csharp
Betas = ["compact-2026-01-12"],
ContextManagement = new BetaContextManagementConfig
{
    Edits = [new BetaCompact20260112Edit()],
},
```